Running Claude Code with the `-p` flag doesn't start a plugin's monitors. Claude Code reads a plugin's monitors array from `monitors/monitors.json` unless the manifest, `plugin.json`, says otherwise. To use another `.json` file, or to write the array directly in the manifest, set `monitors` inside the `experimental` object, giving the key `experimental.monitors`. The manifest shape of keys under `experimental` is subject to change.